**Which Compliance API endpoints page with `page` instead of `after_id`?**

My paging loop for the Claude Compliance API Activity Feed uses `after_id`. Can I reuse it for listing users and projects?

**Answer:** Not as written. The directory, project and session endpoints use an opaque `page` token in place of `after_id` and `before_id`. That covers organizations, users, roles, role permissions, groups, group members, projects, project attachments, local and remote sessions, and session messages. On these, read `next_page` from a response and send that value, unchanged, as the `page` parameter of the following request. Don't edit or assemble the token. A malformed one returns a 400 `invalid_request_error`, the same status and type as a malformed `after_id`, with message text specific to the endpoint.